**If my code forgets an ID on an EFS request to Bedrock, I'll get an error, right?**

Only for one of the two IDs. A platform's Enterprise Frontier Safeguards (EFS) request on Amazon Bedrock has to identify the end customer's Bedrock project and the user profile linked to it, which is the record that identifies that customer to Anthropic. It also has to be sent to the `bedrock-runtime` endpoint in the project's Region.

Leave out the user profile, or send one other than the linked profile, and the request is rejected with a 400 error. Leaving out the project is quieter: the request can succeed with no error and be served without EFS. A successful response therefore doesn't prove that EFS applied, so make sure your code attaches the project ID every time.